**Q: Does the clinical-trial-protocol skill in Anthropic's anthropics/healthcare repo just run web searches to work out the FDA pathway for my product?**

A: No. The skill has built-in FDA database access for regulatory pathway research, and it uses direct FDA database URLs rather than generic web searches. That research belongs to Step 1 of the workflow, the step that looks for similar trials, FDA guidance and published protocols. The device and drug databases listed for Step 1 are 510(k), PMA, De Novo, Drugs@FDA, Orange Book and Purple Book. In the skill's prerequisites this FDA access is marked "Built-in", whereas the clinical trials MCP server is marked "Required" and has its own installation instructions.